**A teammate is still working in a chat tied to a Claude project that I'm about to delete with the Compliance API. Could that disrupt them?**

It could. On December 11, 2026, the Compliance API gained the ability to delete projects in the new projects experience, as well as their files. Deleting such a project also deleted its remote sessions, and that could affect chats that continue in those sessions. If your teammate's chat continues in one of the project's remote sessions, it is exposed to the deletion.

Talk to them about timing, and export whatever you must keep before you send the delete request.